**"Just give me the best one"**

The founder of a grant-writing service tells her engineer to put the new drafting agent on whichever Claude model tops the range. The engineer suspects the top model is not the usual place to begin.

Claude Fable 5.2 (`claude-fable-5-2`) is Anthropic's most capable model open to all customers. Even so, most workloads start with Claude Opus 5.6 (`claude-opus-5-6`), and so does the capability-first approach, which begins with a highly capable model and optimizes afterward. Opus 5.6 is built for long-running agentic coding and knowledge work.

The engineer implements on Opus 5.6, optimizes the prompts and runs evals. Effort, a parameter that trades intelligence for speed and cost, comes next: if evals at `xhigh` or `max` effort still fall short on demanding reasoning or long-horizon agentic work, the agent moves to Fable 5.2.